Kofi, a cloud engineer at a ticketing company, set up Claude Desktop on Bedrock and has just turned on sign-in for the Office apps. Marketing staff log in from PowerPoint and get a message that the add-in can't use something in the organization's setup. He needs to know which part it rejects.

With sign-in through the Enterprise Admin Console, the Claude for Microsoft 365 add-in gets its connection from the console. Two messages identify an unsupported Bedrock setup:

| Message | Cause |
| - | - |
| "This add-in can't use your organization's Bedrock base URL" | The connection has a custom Bedrock base URL. |
| "This add-in can't use your organization's inference provider" | The connection uses Bedrock Mantle. |

The add-in supports neither. Kofi reads the exact wording in a screenshot, then compares it with the Connection page under Desktop 3P.